**A "think harder" button that hurts the cache hit rate**

A chat product on the Claude API adds a button that raises reasoning for the next reply, and cache hits fall whenever users press it. If the button rewrites the top-level effort or `thinking.type`, it is modifying the cached prompt, so earlier cached content may no longer match. Leave those two values constant from the first turn to the last. The button can adjust effort mid-conversation without losing the cache by using per-message effort.